**`ant auth status`**

`ant auth status` shows which credential the `ant` CLI is using. After `ant` (1.43.0 or later) is configured for Claude Models on Google Cloud (Anthropic managed), the Anthropic-operated Claude API reached through a Google Cloud project, this command serves as the confirmation step. The active credential should be `Google Cloud`.

```bash
ant auth status
```